**Could someone show a complete curl command for creating a Managed Agents session on Claude Platform on AWS? I keep finding the pieces separately.**

This is the full call to the beta Claude Managed Agents Create Session endpoint on Claude Platform on AWS:

```bash
curl https://aws-external-anthropic.$AWS_REGION.api.aws/v1/sessions \
    -H 'Content-Type: application/json' \
    -H 'anthropic-version: 2026-10-21' \
    -H 'anthropic-beta: managed-agents-2026-04-01' \
    --aws-sigv4 "aws:amz:$AWS_REGION:aws-external-anthropic" \
    --user "$AWS_ACCESS_KEY_ID:$AWS_SECRET_ACCESS_KEY" \
    -H "x-amz-security-token: $AWS_SESSION_TOKEN" \
    -H "anthropic-workspace-id: $ANTHROPIC_AWS_WORKSPACE_ID" \
    -d '{
          "agent": "agent_011CZkYpogX7uDKUyvBTophP",
          "environment_id": "env_011CZkZ9X2dpNyB7HsEFoRfW",
          "initial_events": [
            {
              "content": [
                {
                  "text": "Where is my order #1234?",
                  "type": "text"
                }
              ],
              "type": "user.message"
            }
          ],
          "title": "Order #1234 inquiry"
        }'
```

Set five environment variables first: `AWS_REGION`, `AWS_ACCESS_KEY_ID`, `AWS_SECRET_ACCESS_KEY`, `AWS_SESSION_TOKEN` and `ANTHROPIC_AWS_WORKSPACE_ID`. The command uses no Anthropic API key, since AWS SigV4 signing authenticates it. Replace the sample agent ID, environment ID, first message and title with your own values.